Blackthorn Forge MCP for Native Salesforce Event Management is an MCP server from Blackthorn, listed in the Claude marketplace. An MCP server supplies Claude with tools it can call, and this one lets Claude create, query and report on events, attendees, tickets, sessions, forms and email campaigns, working live against a Salesforce org. The underlying product is Blackthorn Events, which turns Salesforce into an event platform. Through the server, Claude operates Blackthorn Events directly, with no exports and no copy-paste.